**Agentic Coding Defined**

Anthropic's article "What are the key benefits of transitioning to agentic coding for software development?" separates two ways of using AI to write software. In AI-assisted coding, tools complete syntax and answer documentation questions. In agentic coding, a system such as Claude Code carries out a whole development task autonomously: it navigates the codebase, works out dependencies, edits multiple files and verifies that its changes work. The article sums up the contrast by saying that autocomplete reduces keystrokes, chat assistants explain concepts, and agentic systems implement features.

One sample request shows the difference. Given "add pagination to the user listing API," an agent does more than suggest snippets. It locates the relevant endpoint, analyzes how that endpoint is currently implemented, and adds pagination logic that follows the project's patterns. It also updates the related tests and makes sure the change integrates with the existing database queries.

Agentic coding differs from traditional development automation as well. That kind of automation runs on predetermined scripts, with every step mapped in advance, and the scripts break when their assumptions change. An agentic system, as Anthropic describes it, assesses each task dynamically, picks tools suited to the context, evaluates its results and changes strategy when a first approach fails.

The division of labor follows from these abilities. Agents take on the implementation details, and developers concentrate on architecture, user experience and business logic. Anthropic's position is that the technology has matured from an experimental concept into production-ready systems that developers can rely on daily.